**RBS says my Claude message has no `role` or `content`**

*I type values as `Anthropic::MessageParam` in RBS. I avoided the lowercase `message_param` alias because that's the hash form. What now?*

The alias changed meaning, and it is now the one you want. `Anthropic::Models::message_param` used to describe the hash form of a message. In Ruby SDK v2 (Claude API version `2026-10-21`) it is the union of `UserMessageParam`, `AssistantMessageParam`, and `SystemMessageParam`. A value typed `Anthropic::MessageParam` has neither `role` nor `content` in RBS, which explains your errors. Switch those signatures to the alias. Beta messages have the equivalent `Anthropic::Models::Beta::beta_message_param`.